**I assumed that everything the Pitch Agent's deck check flags has to be fixed before the client sees the deck. Is that so?**

Not everything. The ib-check-deck skill in Anthropic's anthropics/financial-services repository sorts issues into three severity levels, and only the top one is tied to delivery. Critical issues are marked "must fix before client delivery". Important issues are marked "should fix", and Minor issues are "polish items". A calculation error, for example, is Critical and has to be corrected before the deck goes out. A missing chart source is Important, so it should be fixed, and a spacing problem is Minor.